Planning an agent that clicks, types and captures screenshots on a desktop involves checking where that capability can run. Through the Messages API it works when your application executes Claude's calls in an environment you manage. One Claude Platform product is excluded at present: the computer use tool, which supplies this desktop control, isn't currently available in Claude Managed Agents.